The suspected-duplicate test for Xero in Anthropic's month-end-prep skill (Small Business plugin) flags a pair of documents only when four conditions all hold. They share the same `contact.name`. Their `total` values match within 0.01 in the business currency. Their dates fall within 5 calendar days of each other. And either both are unpaid (`AUTHORISED`), or one is unpaid and the other was paid within the window. The usual false positive is a recurring weekly bill from the same supplier.